**Authorizing a host in a Zoom Meeting SDK start flow**

Start flows in a Zoom Meeting SDK app use a token that authorizes the host. A developer generates it through the user token endpoint of the Zoom REST API, and flows that are not host flows do not need it. The meeting-sdk skill of the partner-built Zoom plugin for Claude, in the anthropics/knowledge-work-plugins GitHub repository, keeps this host authorization token in the environment variable `ZOOM_ZAK`.